**We use Claude Platform on AWS. Can I acknowledge a self-hosted work item with the usual `api.anthropic.com` URL and bearer key?**

On Claude Platform on AWS, the beta Acknowledge Work request goes to a regional host and is signed with AWS SigV4:

```bash
curl https://aws-external-anthropic.$AWS_REGION.api.aws/v1/environments/$ENVIRONMENT_ID/work/$WORK_ID/ack \
    -X POST \
    -H 'anthropic-version: 2026-10-21' \
    -H 'anthropic-beta: managed-agents-2026-04-01' \
    --aws-sigv4 "aws:amz:$AWS_REGION:aws-external-anthropic" \
    --user "$AWS_ACCESS_KEY_ID:$AWS_SECRET_ACCESS_KEY" \
    -H "x-amz-security-token: $AWS_SESSION_TOKEN" \
    -H "anthropic-workspace-id: $ANTHROPIC_AWS_WORKSPACE_ID"
```

Your access key ID and secret key go in `--user`. This example also sends the session token in `x-amz-security-token` and the workspace ID in `anthropic-workspace-id`, along with the version and beta headers. The call moves a queued work item to `starting`. The pre-built environment worker in the SDKs and CLI calls the endpoint automatically, so you do not need to invoke it directly.